**`vsdkReportDaily`**

`vsdkReportDaily` identifies the Zoom Video SDK API operation that gets the daily usage report. Its method is GET and its path, appended to the base URL `https://api.zoom.us/v2`, is:

```
GET /videosdk/report/daily
```

It is one of the five operations tagged Video SDK Reports in `video-sdk-api.md`, a reference file in the rest-api skill of the partner-built Zoom plugin in anthropics/knowledge-work-plugins, whose methods and paths are generated from the official Zoom API Hub.